**Q: How does the `/build-zoom-bot` workflow end?**

Its fourth and final step tells Claude to "Call out environment and lifecycle constraints early." The skill belongs to the partner-built Zoom plugin in Anthropic's `anthropics/knowledge-work-plugins` repository and guides Claude when it helps design a Zoom bot. Although this instruction is last in the list, the word "early" means the constraints are to be raised near the start of the design work. The three steps before it are clarifying whether the bot needs to join, observe, transcribe, summarize, or act; routing to Meeting SDK and RTMS; and adding the REST API and Webhooks when needed.